**`BetaBrowserNavigateResult` and `BetaScreenshotResult` as Claude reads them**

`BetaBrowserNavigateResult` is what a driver's `navigate` member returns in the SDK browser toolset (beta, Python and TypeScript). The SDK renders it for Claude in this format:

```
Navigated to {url} — {title} (HTTP {status})
```

`BetaScreenshotResult` serves two members, `screenshot` and `zoom`, and Claude receives it as one image block. A driver here is a subclass of `BetaAbstractBrowserToolset20260801`, and its members are the browser actions that Claude can call.